**Our finance team is tired of fronting Claude API costs for clients. Is there a built-in way to shift the bill to them?**

Yes: Linked billing, a beta feature of Claude Platform OAuth on the Claude API. You send each customer to approve your OAuth app, and they do it once. The approval creates a connection between their Claude organization and one of your user profiles, which are records in your own organization that stand for customers. Your back end saves that connection. From then on, Claude API requests that you bill through that profile are paid by the customer's organization. Claude Platform OAuth is prerelease software whose endpoints, parameters and behavior can change during the beta, and it might not be suitable for production use.